A tech lead preparing a launch notices that the example shopping server always acts for the same shopper. A teammate proposes letting the agent pass along a customer number with each tool call.

The README of storefront-mcp-server in anthropics/commerce-agents, the MCP server that a hosted shopping agent on Managed Agents calls, rules that out: "a user id is never a tool argument." The reference server acts for one customer, named by the environment variable `STOREFRONT_MCP_USER_ID`, which explains what the lead observed.

According to the README, a production server works differently. It derives the customer from the authenticated request, builds a `ShoppingSessionContext` per connection from it, and keys the executor, cart and memory by that identity. For the launch, the team's own server has to take each customer's identity from authentication instead of from the environment variable or the agent's tool calls.